**Counting the sessions that began in July**

Aisha, an operations analyst, wants to know how many sessions staff started in July. Her script downloads every session and discards the other months afterward.

The Claude Compliance API can filter on the server. `GET /v1/compliance/apps/sessions/local` accepts a `created_at` object whose parameters compare against the time of a session's first inference call:

- `gt`: strictly after the given time
- `gte`: at or after it
- `lt`: strictly before it
- `lte`: at or before it

For July in UTC, Aisha sets `gte` to `2026-07-01T00:00:00Z` and `lt` to `2026-08-01T00:00:00Z`. A session that starts exactly at midnight on August 1 then falls outside the July window. Each value is an RFC 3339 timestamp, and a UTC offset is required, so a bare `2026-07-01T00:00:00` lacks a needed part. The trailing `Z` supplies it.